The Haiku coding block for the beta advisor tool also governs how an executor model such as Claude Haiku 4.5 handles what the stronger advisor model says:

```text
Give the advice serious weight. If you follow a step and it fails empirically, or you have primary-source evidence that contradicts a specific claim (the file says X, the paper states Y), adapt. A passing self-test is not evidence the advice is wrong -- it's evidence your test doesn't check what the advice is checking.
```

When data already retrieved conflicts with the advice, the block asks for one more advisor call to reconcile them, not a silent switch. It targets mostly coding or write-task workloads.